`FetchResult` is the Python dataclass that the fixed async API client returns for every request in the Claude Cookbook "Memory & context management with Claude Sonnet 4.6" (published May 22, 2025). Claude introduced it during a code review so that successes and errors are both captured and share one structure. Its `is_success` property is true when no error was recorded, which lets callers tell the two kinds apart.

```python
@dataclass
class FetchResult:
    endpoint: str
    status: int = 0
    data: Any = None
    error: str = None

    @property
    def is_success(self) -> bool:
        return self.error is None
```